**Show only our server's reason when Inference hooks deny something**

*Our `deny_reason` already says everything. How do I drop the extra line? Leaving the box blank didn't work.*

A blank box brings in the built-in default, which tells users to contact their administrators. Switch the appended message off instead, and users see only the `deny_reason`.

When your AI security server denies a request or a file in Claude Enterprise Inference hooks, the error has up to two parts. First comes the per-request `deny_reason`, if the server sent one. After a blank line comes the appended message, which is one of three things: your **Custom blocked prompt message** of up to 500 characters, the default, or nothing. Custom text typically names a contact or explains where to request an exception.